Each browser action's outcome decides whether the next one in the turn may run, so Anthropic's manual Python loop for Claude's beta browser toolset takes the calls strictly in sequence. After the driver answers a call, the loop reads the error marker on the returned block:

```python
result = browser.tool_result(call)
failed = bool(result.get("is_error"))
results.append(result)
```

An error result sends the rest of that turn down the "not executed" path. The variable that remembers this is `failed`, reset to `False` for the next turn. TypeScript does the same with `await browser.toolResult(call)`.